`aiohttp` is an alternative HTTP backend for the async client of the Anthropic Python SDK, whose default backend is `httpx2`. It offers improved async performance and better concurrency. Install it with `pip install "anthropic[aiohttp]"`, then pass `DefaultAioHttpClient()` as `http_client` and open the client with `async with`.

```python
import asyncio
from anthropic import AsyncAnthropic, DefaultAioHttpClient


async def main() -> None:
    async with AsyncAnthropic(http_client=DefaultAioHttpClient()) as client:
        message = await client.messages.create(
            max_tokens=1024,
            messages=[{"role": "user", "content": "Hello, Claude"}],
            model="claude-opus-5-6",
        )
        print(message.content)


asyncio.run(main())
```